**Q: I assumed the agent in Anthropic's Agent SDK workshop demo always starts from scratch each time I run it. Can it carry anything over?**

It can, once you reach Stage 3. The guided demo (`01-guided-demo`) in the `anthropics/agent-sdk-workshop` repository has a switch in `config.py` named `ENABLE_MEMORY`, and turning it on lets the agent remember between runs. It is the last of the three switches, after `ENABLE_TOOLS` and `ENABLE_SUBAGENTS`.

The Python implementation is in `memory.py` and has two parts: a memory tool and a context-injection hook. Look through that file when you get to Stage 3, but leave it unedited, because `config.py` is the only file you change. Run `./workshop demo` from the repository root after flipping the switch.